**How can I list a refund tool up front for caching's sake but keep Claude from seeing it until an order has been looked up?**

Declare it in `tools` with `defer_loading: true`. Under mid-conversation tool changes in the Messages API, every tool in `tools` is offered from the start of the conversation by default. A tool marked `defer_loading: true` is the exception and stays withheld until a `tool_addition` block surfaces it. After the order lookup, append:

```json
{
  "role": "system",
  "content": [
    {"type": "tool_addition", "tool": {"type": "tool_reference", "name": "issue_refund"}}
  ]
}
```

Tool changes are in beta on models that support mid-conversation system messages, such as `claude-opus-5-6`, and need the `inline-tools-2026-09-15` or `mid-conversation-tool-changes-2026-07-01` header.